A mistaken fund name on a document taken into a client meeting does more harm than a blank one. That principle governs what happens when iCapital returns a holding labeled with nothing but its internal product id. The fund's name, its manager and its strategy may not be guessed from the id, copied from an earlier brief, or supplied from what is known about the manager. Anthropic wrote this instruction for Claude into alts-brief, the alternative-investments review skill of the Claude for Financial Advisors plugin.